**A website link fails while using Claude to search**

Now and then a website link may fail to work when Claude is being used to look things up on the internet. Anthropic acknowledges this as an occasional occurrence and lists it among the limitations of web search, the feature that lets supported models in the Claude apps, for instance Haiku 5.5, Opus 5.5 and Sonnet 5, bring current web content into a chat along with citations.